A copy, in the Compliance API Activity Feed, is the linked organization's record of an activity that was recorded once for the parent organization. Sign-ins, sign-outs, and some setting changes get this treatment, with one copy for each linked organization that the activity applies to. A key restricted to one organization reads that organization's copies. The feed does not backfill copies, and activities from before December 2026 have none.